**The type of `expiresAt` in Java vault credential builders**

`expiresAt` takes a `java.time.OffsetDateTime` in the Anthropic Java SDK. The method belongs to the builders for MCP OAuth credentials kept in a Claude Managed Agents vault (beta), the object that holds MCP server credentials, and it states when the credential's token expires. It appears on `BetaManagedAgentsMcpOAuthCreateParams` for new credentials and on `BetaManagedAgentsMcpOAuthUpdateParams` for rotated ones.

```java
import java.time.OffsetDateTime;

.expiresAt(OffsetDateTime.parse("2026-04-15T00:00:00Z"))
```